Before a business reporter prints a company's figures, his editor asks one question: which document does each number come from? He wants a data feed inside Claude that lets him answer without hunting through files.

Daloopa, a connector on the Claude marketplace, describes a design aimed at that question. According to its listing, Daloopa supplies high quality fundamental data sourced from SEC filings, investor presentations and any public financial documents. The listing adds that hyperlinks to the source document overlay each data point. By that account the link sits on the individual figure, so the reporter could follow it from a number to the filing or presentation behind it and show the editor the original. The words "high quality" are the listing's own description of the data.